`claude mcp add` saves an MCP (Model Context Protocol) server configuration in Claude Code without validating credentials. A placeholder such as `YOUR_GITHUB_PAT` is accepted when the command runs, and the server then fails to connect later. To verify the setup, run `/mcp` and look at the server's row. A checkmark means the server is connected. An ✘ appears for a server with bad credentials, and its failure detail includes the HTTP status that the server returned, such as a 401.